Email delivery rate, as the performance-report skill in Anthropic's knowledge-work-plugins marketing plugin defines it, is emails delivered / emails sent. The skill's benchmark range is 95-99%, and the metric shows list health and sender reputation. Email bounce rate uses the same denominator: bounces / emails sent. Its benchmark is under 2%, and it shows list quality and data hygiene.